"IT says it's rolled out, so why can't Claude see my calendar?" Joanne, an executive assistant, asked after a company announcement that Claude could now work with Outlook and Teams.

One step is left, and it is hers. Her administrators have deployed the configuration for the remote Microsoft 365 connector, the Anthropic-hosted link between Claude Desktop on 3P and the organization's Outlook, OneDrive, SharePoint, and Teams data. After that deployment, each user signs in individually:

1. Open **Plugins** in Claude Desktop.
2. Find Microsoft 365 under **From your organization**.
3. Select **Add** next to it.

Joanne's browser then opens the sign-in page of her organization's Microsoft Entra tenant. Once she consents there, the connector is ready to use in conversations, and she can ask Claude about the week's meetings.